# Using the request again after sending it

At a bakery chain, a Rust service asks Claude for slogan ideas and then wants to carry on with the same request. The compiler objects that the parameters were already given away in the first call, and the developer's stopgap is to rebuild them from scratch each time.

In the Anthropic Rust SDK, which is in beta, a message goes to the Claude API through `client.messages().create(...)`, and that method accepts the parameters in two forms. For a single request, pass them by value:

```rust
let message = client.messages().create(params).await?;
```

When they are needed afterwards, pass a reference. The parameters stay available, so the next turn builds on them:

```rust
let reply = client.messages().create(&params).await?;
let params = params
    .add_message(reply)
    .add_message(MessageParam::user("Give me punchier ones."));
let reply = client.messages().create(&params).await?;
```